**Who produced this tool result?**

During an incident review at a game studio, Wen sees two differently named result events in the transcript of a build-triage agent. One starts with `user.`, yet nobody on her team wrote code to send it.

The agent uses Managed Agents on Amazon Bedrock (beta Claude API), where the two names mark different paths. An `agent.tool_result` event holds the result of a call that the service ran or ended itself. Examples are a memory tool call, or a built-in tool call that was interrupted or denied. A call that goes to the sandbox normally gets a `user.tool_result` event instead, even when the sandbox does not start or stops answering.

Wen therefore should not read `user.tool_result` as proof that the sandbox was healthy. Clients cannot send either event; her team reads both from `GET /anthropic/v1/sessions/{session_id}/events/stream`.